A flag about cash needed for capital calls must point to a table row, so an upcoming call is entered in the fund's Recent Activity cell, marked upcoming with amount and due date, after the calls and distributions from the lookback window. Recent Activity sits among nine columns, alongside Fund, Manager/Strategy, Commitment, Called-to-Date, NAV, Unfunded, Lockup/Liquidity and As-of Date, with one row for each position. This is the Step 3 position table of alts-brief in Anthropic's Claude for Financial Advisors plugin.